**Questions about low memory and repeat failures in Claude Code agent view**

Agent view (`claude agents`, research preview) lists background sessions, which a process called the supervisor hosts.

*A row says `possibly low memory — free some up and retry`. Is memory the confirmed cause?*
No, the note is a hypothesis. It appears when the session's process exited silently before startup finished, meaning it wrote no error and wasn't stopped by a signal, at a moment when the host reported low memory. Whenever the process did write an error, the row displays the error in place of the note.

*How do I get that session going?*
Free up memory on the host and press `Enter` on the row. Press it a second time if the footer asks. The supervisor then launches a new process for the session.

*Why did idle sessions stop when I hadn't touched them?*
When host memory stays low, the supervisor stops idle sessions on its own to free resources.

*Are pinned sessions exempt from that?*
Not entirely. If stopping the other idle sessions freed nothing, the supervisor stops idle pinned sessions as well.

*I restarted the supervisor, the stop command printed `stopped`, and the background service still doesn't respond. What next?*
Check your platform and version. On macOS or Linux with Claude Code older than v2.1.300, update and then run both restart commands again:

```bash
claude update
claude daemon stop --any --keep-workers
claude agents
```

The `--keep-workers` flag keeps background sessions running through the restart. On those two platforms, run the last command within about a minute of the old supervisor ending, or the sessions stop.